Anthropic staff handling a Safety Case can't read your Transcripts when Anthropic Human Review is off, as the Enterprise Frontier Safeguards beta requires. What they see is limited to details such as the case's ID, its category and any proposed action. A request for help should cite the ID and doesn't have to quote or attach a Transcript. Questions about a case, or about trying the process with a test Safety Case before a real one arrives, go to your Anthropic account team.